Aisha, an employment lawyer, spends her first hour each day combing email, tickets, and chat just to learn what needs attention.

In Claude Cowork, she can put the Legal plugin's `/brief` skill in daily mode on a morning scheduled task, so it runs on its own. At the time she sets, it reads her inbox, tracker, and chat and leaves one short memo covering what's due today, what's new, and what's urgent. She creates it with a prompt like this, swapping in her own time and tools:

```
Set up a scheduled task for every weekday at 8am: read my Gmail, issue tracker, and Slack and run /brief in daily mode to write a memo with what's due today, what's new, and what's urgent.
```

If the task uses a folder on her computer, that computer must stay on and awake with the Claude desktop app open.